# Worked Example: Refreshing an Eligibility List in the Claude API Beta

Consider a platform that serves its own end customers through the Claude API beta. It registers each customer as a user profile with POST `/v1/user_profiles`, which returns the ID to send on requests made for that customer, and it reviews its profiles with GET `/v1/user_profiles`, newest first by default. The eligibility list endpoints share the `/v1/user_profiles` prefix, but only platforms that Anthropic has approved for this can call them. Assume that this platform has the approval and already holds one version of a list.

```
GET /v1/user_profiles/eligibility_lists
GET /v1/user_profiles/eligibility_lists/{eligibility_list_id}
GET /v1/user_profiles/eligibility_lists/{eligibility_list_id}/content
```

**Checking for a change.** The first call, List Eligibility Lists, returns the versions of the eligibility list that `policy` names, with the newest version first. The platform sends `limit=1` and compares the returned `id` with the `id` of the version that it holds. A different `id` means that the newest version has changed.

**Reading the version.** With the second call, Get Eligibility List, the platform reads that one version.

**Downloading and verifying.** The third call, Download Eligibility List, fetches the version's file. The platform measures the length of its copy and computes the copy's SHA-256. It compares the length with the version's `file.size_bytes` and the hash with `file.sha256`. Suppose that the length matches and the hash does not. A difference in either value is enough, so the platform downloads the file again.